# Review of a draft help post about Claude Tag

A teammate drafted three tips for colleagues who use Claude Tag, the Claude app mentioned as `@Claude` in Slack. Each tip needs a correction.

**Draft tip 1:** "Forgot to tag Claude? Edit your message and add `@Claude`."

This won't work. Editing a sent message to add a mention triggers no response, because Claude picks up mentions only from new messages. Tell readers to send a fresh message that includes the mention.

**Draft tip 2:** "Claude answers in any channel inside our Slack Enterprise Grid."

A channel shared across workspaces in an Enterprise Grid can get a refusal. When the workspaces are connected to different Claude organizations, Claude posts "This channel is shared among several Claude workspaces, so Claude cannot respond here" and gives no answer. Where guest access is restricted, readers may first see "This channel is shared across multiple workspaces, and Claude can't verify whether it includes guests, so Claude can't respond here." Both messages mean that the channel spans more than one workspace.

**Draft tip 3:** "If Claude won't answer in a shared channel, keep mentioning it."

Replace this with a change of place. Readers should take the conversation to an internal channel that belongs to a single workspace, or to a DM, and mention Claude there. The same advice covers Slack Connect channels, which are shared with another company, and for those a reader can also ask the Claude admin to turn Claude on. Add one exception: a notice only the reader can see that starts "Claude can't work with you in this conversation: it couldn't confirm" goes to the admin instead.